A hotel group runs each property as a separate Claude organization, and a developer is building a tile that shows when staff at one property last signed in. His query, narrowed to that property's ID, leaves the tile blank.

The cause is the `organization_ids[]` filter on the Compliance API Activity Feed (`GET /v1/compliance/activities`). Some activities belong to an account and are not tied to an organization, and any request that filters by `organization_ids[]` leaves those out of its results.

For one organization's sign-ins and sign-outs, the way to scope the request is through the credential: call the feed with a key restricted to that organization. The tile's back end therefore needs a key restricted to the property it displays, carrying the `read:compliance_activities` scope that the feed requires.